**Inspecting advice while building an agent**

Suppose you want to check which plan the stronger model handed to your executor, the Claude model that does the work. Readability depends on which advisor model the tool entry names. `claude-opus-5-6` returns encrypted advice, legible to the executor and closed to your code. For advice that you can read, name `claude-opus-4-8` in the definition of the advisor tool (Messages API, beta header `advisor-tool-2026-03-01`):

```json
{"type": "advisor_20260301", "name": "advisor", "model": "claude-opus-4-8"}
```